**Q: Some of our Claude Enterprise plugins are updated in claude.ai, some by CI, some from Git. Do they all get version history, and how do I tell what members are running?**

All three routes behave alike here. Every upload creates a new, immutable version, whether it comes from the Plugins API, from claude.ai or from a Git synchronization.

A plugin carries two pointers into that history. `latest_version_id` is the newest version, and `served_version_id` is the version members are served. They can differ:

```json
"served_version_id": "pluginver_01Km7tL4pR9xF5sU2zV3jP6q",
"latest_version_id": "pluginver_01Jd5sK2nQ8wE4rT6yU1iO3p"
```

Here a newer version is stored but not served. For what members are running, read `served_version_id`. For the history, call `GET /v1/organizations/plugins/{plugin_id}/versions`.